Mid-restore, a developer at a sheet-music app wants the arrangements out of one Kubernetes sandbox of self-hosted Claude Managed Agents. She copies its `/workspace` directory through the `worker` container:

```bash
SANDBOX=<sandbox-name>
kubectl -n cma exec "$SANDBOX" -c worker -- tar -C /workspace -cf - . > "$SANDBOX.tar"
```

If `kubectl` finds no pod, she installs `jq` and builds a temporary pod, `copy-workspace-$SANDBOX`, from the sandbox's pod template. It mounts the PersistentVolumeClaim `workspace-$SANDBOX` read-only, runs `tar`, and is deleted afterward:

```bash
kubectl -n cma get sandbox "$SANDBOX" -o json | jq --arg volume "workspace-$SANDBOX" '{
  apiVersion: "v1", kind: "Pod", metadata: {name: ("copy-" + $volume)},
  spec: (.spec.podTemplate.spec | {
    runtimeClassName, nodeSelector, tolerations, imagePullSecrets, securityContext,
    automountServiceAccountToken: false, restartPolicy: "Never", terminationGracePeriodSeconds: 1,
    containers: [.containers[] | select(.name == "worker") | {
      name: "copy", image, resources, securityContext, command: ["sleep", "3600"],
      volumeMounts: [.volumeMounts[] | select(.mountPath == "/workspace") | .readOnly = true]}],
    volumes: [{name: "workspace", persistentVolumeClaim: {claimName: $volume, readOnly: true}}]})}' \
 | kubectl -n cma create -f - &&
  kubectl -n cma wait "pod/copy-workspace-$SANDBOX" --for=condition=Ready --timeout=5m &&
  kubectl -n cma exec "copy-workspace-$SANDBOX" -- tar -C /workspace -cf - . > "$SANDBOX.tar"
kubectl -n cma delete pod "copy-workspace-$SANDBOX"
```

She replaces `cma` with her environment's namespace.